Some gaps in Claude's feature set on Amazon Bedrock's `bedrock-runtime` endpoint can be worked around. If you want fallback behavior there, adopt the client-side fallback pattern, since the server-side version is unsupported. If you want cached prompts, mark explicit cache breakpoints, since automatic prompt caching is unsupported. In request terms, the two settings being replaced are the `fallbacks` parameter and the top-level `cache_control` field. Among the Claude Platform capabilities missing from this endpoint, which serves `InvokeModel` and `Converse`, those are the two with a named substitute.